**Putting together our internal engineering newsletter and I'd like to cite the official Claude Sonnet 5.6 launch. What's the link?**

Anthropic's launch post for Claude Sonnet 5.6 is on anthropic.com at https://www.anthropic.com/claude-opus-5-6-and-sonnet-5-6. The URL mentions Opus 5.6 as well, and it is the correct announcement link for Sonnet 5.6. For your dateline, the model was released on December 21, 2026, and its Claude API model ID is `claude-sonnet-5-6`.

Readers who plan to adopt the model may want two Claude Platform links next to the announcement. The page at https://platform.claude.com/docs/en/models/sonnet-5-6/whats-new-sonnet-5-6 reviews capabilities and breaking changes, and https://platform.claude.com/docs/en/models/sonnet-5-6/migration-guide covers moving code over from an earlier model.